A PHP developer at a wine importer wants the newer version of the tool that lets Claude run code for margin calculations. Assuming that new versions need special access, he has spent a morning hunting for an opt-in header to add.

There is none to find. On June 18, 2026, support for the code execution tool version `code_execution_20260120` was added to the PHP SDK, along with the Python, TypeScript, Go, Java, Ruby and C# SDKs. No beta header was required. Adoption meant changing the `type` field of the tool definition:

```
type: "code_execution_20260120"
```

That version added REPL state persistence and was the minimum for programmatic tool calling. It was available on Claude Fable 5, Claude Mythos 5, Claude Opus 4.5 and newer, and Claude Sonnet 4.5 and newer, so he also checks that the importer's model is on that list.